For weeks, Hannah tested her language-course MCP App by adding its server URL to Claude, and the lesson website loaded inside the app once she allowed it. Then the connector got a Community listing in the Connectors Directory at the same URL. She changed no code, but the lesson site stopped showing.

The lesson page is an embedded site, a website that an MCP App loads in an `<iframe>` inside its view. When a connector's server URL matches a directory listing, Claude treats it as that directory connector, even if the user added it by URL. Under a Community listing Claude blocks the origin, so a site that loaded during testing is now blocked.

For a directory connector, a site loads only under a Verified listing that allows its origin. Claude shows no message when it blocks one, so Hannah should show a fallback in the view.